**Q: Am I right that the Duvo plugin for Claude has tools made specifically for Pulse dashboards? I want to be sure before I add it.**

That's correct. Pulse dashboards are among the things the Duvo plugin lets you pull up after you connect your Duvo workspace, along with Clarity processes. The plugin's Claude marketplace listing shows two tools with Pulse dashboards in their names. One is `answerPulseDashboardQuestion`, for answering a Pulse dashboard question. The other is `attachPulseDashboardConnection`, for attaching a connection to a Pulse dashboard. You can find both in the tool list at claude.com/marketplace/plugins/duvo-mcp.